**I figured "AWS is AWS," so I planned one Claude Opus 4.6 model name for both Claude Platform on AWS and Bedrock. A colleague says that's wrong. Who's right?**

Your colleague is. These are two separate routes to Claude Opus 4.6, and each has its own model ID:

```
Claude Platform on AWS:            claude-opus-4-6
Amazon Bedrock (bedrock-runtime):  global.anthropic.claude-opus-4-6-v1
```

On Amazon Bedrock, the model is served from the `bedrock-runtime` endpoint through the InvokeModel and Converse APIs, which use Bedrock-style IDs. That makes Bedrock the single exception. Claude Platform on AWS shares the short `claude-opus-4-6` ID with the Claude API, Microsoft Foundry, and both Google Cloud offerings (Google managed and Anthropic managed).